A platform engineer is building an internal dashboard that lists the custom expertise packages his company has uploaded for Claude, showing each one's readable name and newest version. He needs to know which client and which attributes to use. According to the Skills cookbook's CLAUDE.md in anthropics/claude-cookbooks, Anthropic SDK 2.x makes the Skills and Files APIs generally available (GA) as `client.skills` and `client.files`. Skills are packages of instructions, executable code and resources that give Claude specialized capabilities. In 2.x, a skill object exposes `display_name` and `latest_version_id`, and skill versions are addressed by `id`. His dashboard should therefore read `display_name` for the label, read `latest_version_id` for the newest version, and refer to any particular version by its `id`. The cookbook asks for SDK version 2.0.0 or later.